"I was in the middle of a grant summary and Claude asked me to sign in again," a program officer told Aisha, the administrator who had capped sessions at eight hours that afternoon in Claude for Government. The officer had signed in ten hours earlier.

The cap is the **Maximum session length** setting, the longest a member can stay signed in even while active. It always counts from when the member originally signed in, not from when the administrator saved the value. A session already older than the new maximum therefore ends when it picks up the change, and the member is prompted to sign in again. What happens at that prompt is up to the agency's identity provider, which decides whether the member must authenticate again or is passed straight through.